Grace is building a mock server so that her team's marketplace app can be developed offline. She wants a realistic stand-in for the reply Anthropic gives right after a seller is registered.

Anthropic's example response for the Claude API's beta Create User Profile endpoint (`POST /v1/user_profiles`) provides one. The new profile has no enforcement actions, is unrestricted, shows no policy attestations, and has identical creation and update times:

```json
"created_at": "2026-03-15T10:00:00Z",
"enforcement_actions": [],
"enforcement_status": "unrestricted",
"policy_attestations": {},
"updated_at": "2026-03-15T10:00:00Z"
```

The status `unrestricted` means no enforcement action is open; the other values are `pending`, `restricted` and `banned`. An empty `policy_attestations` map proves little by itself, because without the `platform-efs-attestation-2026-11-05` beta header it can be `{}` whatever the profile holds.